**Design note: detecting changes in a Claude API memory store without downloading text**

*Goal.* Our sync tool mirrors a memory store (beta, Claude API) to local files. Each memory is a text document at a path in the store, and the tool should fetch text only for memories that differ from the local copy.

*What the API provides.* The `view` query parameter decides whether a `memory` or `memory_version` in a response includes its `content`. Retrieve operations default to `full`, whereas list, create and update operations default to `basic`. Under `view=basic`, `content` comes back as `null`, but `content_size_bytes` and `content_sha256` are always populated. Listing with `view=full` caps each page at 20 items.

*Decision.* The tool lists in the basic view and compares hashes. Since the server performs no content normalization, a memory's `content_sha256` equals the SHA-256 of its UTF-8 bytes, which Python can reproduce:

```python
import hashlib

def local_hash(text):
    return hashlib.sha256(text.encode("utf-8")).hexdigest()
```

Only a mismatch triggers a retrieve call, whose default `full` view returns the text.

*Pushing edits.* The hash of the last synced text also serves as the `content_sha256` value in an update precondition, the condition that a stored memory must meet for an update to apply. No extra read is needed to obtain it.

*What we record.* A 200 response from Update a Memory is a memory object with `id`, `content_sha256`, `content_size_bytes`, `created_at`, `memory_store_id`, `memory_version_id`, `path`, `type` (`"memory"`), `updated_at` and `content`. The tool saves `id`, `path` and `content_sha256`. It ignores `content`, which is `null` under the default view for updates.